At a local history archive, Adaeze has already described her output fields as a custom tool for the Claude API. Now she has to write the message itself, and her draft runs the scanned letter and her instructions together in one paragraph.

The Claude Cookbook recipe on JSON extraction with tool use, from April 2024, gives her a prompt layout in Python for `claude-haiku-5-5`. The input text goes between XML-style tags such as `<article>` or `<document>`, and the message closes with a direct instruction that names the tool. For its entity extraction tool, `print_entities`, the prompt is:

```python
query = f"""
<document>
{text}
</document>
Use the print_entities tool.
"""
```

The summarization example does the same with `<article>` tags and the closing line "Use the `print_summary` tool." Adaeze puts her letter in `text` and writes her own tool's name in the last line.